**Q: How do I stop Claude Desktop from handing Auto mode's safety check to our gateway's provider? Can I just set it in `gateway.yaml`?**

Set the Claude Desktop managed key `inferenceGatewayAutoModeServerChecks` to `false`, and keep it out of `gateway.yaml`. A Claude apps gateway won't start with the key in that file.

Claude Desktop v6.28899.2 (2026-11-19) turned this key on when unset, as a breaking change, so that on Gateway connections the gateway's provider ran Auto mode's safety check. The same release let `false` keep the built-in check, with two limits. It took effect only after users relaunched, and it lasts only until Claude Code drops the built-in check, so treat `false` as a temporary option.